A freelance video editor wants an on-screen presenter to speak a client's script, and he dreads recording a voice track and matching mouth movements to it. QuickDesign's UGC video pipeline, part of the QuickDesign skill in the anthropics/claude-plugins-community repository, removes that job. According to the pipeline, Seedance 2.0 reference-to-video generates each segment's dialogue audio itself, matching the quoted speech in the prompt and lip-synced inside the segment. No separate text-to-speech or lipsync step follows. The editor puts the exact words in quotation marks in the prompt, where `@Image1` labels the reference image:

```
@Image1 in the same exact setting throughout.
<one-sentence action/state for this segment>.
He/She/The person says: "<verbatim quoted speech>".
No music score. No subtitles or on-screen text.
Vertical 9:16 format.
```

The `--generate-audio` option of `quickdesign video generate` is on by default.